`GH_HOST names a host other than github.com` and `GH_REPO names a host other than github.com` are two messages that Claude Code can show for a `gh api` command. Both have the same first fix: ask Claude to state the host on the command itself with `--hostname <host>`.

```bash
gh api --hostname ghe.example.com repos/my-org/my-repo/pulls
```

The `GH_REPO` message needs one more change. If the command contains the placeholders `{owner}` and `{repo}`, have Claude swap them for the real owner and repository names, the way `my-org` and `my-repo` appear above.